**What does a reply tool for a Claude Code channel look like in code?**

It takes two MCP request handlers. In the TypeScript `webhook.ts` example for Claude Code channels (research preview MCP servers that push events into a session), the `ListToolsRequestSchema` handler advertises a tool named `reply` with two required strings, `chat_id` and `text`. The `CallToolRequestSchema` handler runs it:

```ts
mcp.setRequestHandler(ListToolsRequestSchema, async () => ({
  tools: [{
    name: 'reply',
    description: 'Send a message back over this channel',
    inputSchema: {
      type: 'object',
      properties: {
        chat_id: { type: 'string', description: 'The conversation to reply in' },
        text: { type: 'string', description: 'The message to send' },
      },
      required: ['chat_id', 'text'],
    },
  }],
}))

mcp.setRequestHandler(CallToolRequestSchema, async req => {
  if (req.params.name === 'reply') {
    const { chat_id, text } = req.params.arguments as { chat_id: string; text: string }
    send(`Reply to ${chat_id}: ${text}`)
    return { content: [{ type: 'text', text: 'sent' }] }
  }
  throw new Error(`unknown tool: ${req.params.name}`)
})
```

Here `send()` is your outbound function. After delivery the handler returns the text `sent`, and any other tool name throws an error.